**A colleague keeps saying our Claude support bot "needs RAG." What is that, and is it mandatory?**

RAG stands for retrieval-augmented generation. It is not automatically mandatory. The firm requirement is that Claude has the necessary information in its context when it provides product information. In Anthropic's car insurance example, Claude needs the details of electric vehicle coverage in context to tell a customer about that coverage. Meeting that requirement might mean a RAG integration is necessary, so your colleague could be right for your case. Settle it by listing the product questions the bot must answer and asking how the information for each will reach Claude's context.